One platform combines two traits that no other in Claude's vision availability shares: Messages API image input for every Claude model with no special note about base64 or size, and no entry for vision in Claude Managed Agents. A developer extracting content from form images through Messages API calls is covered there, while one planning to show those forms to a managed agent finds nothing listed. That platform is Microsoft Foundry.